Two decisions can be pending at once in the claude-api skill's `latency-optimize` workflow for Claude API applications, for example the cost limit and which result to apply. The agent need not ask twice, because both fit into one tool call as separate questions, each with its own concrete options. Nor does it add an "Other" choice, since a free-text option is attached without being requested. The tool that behaves this way is `AskUserQuestion`, and the agent writes up its findings in the reply before making the call.